# Team chat digest: piloting self-hosted Claude Managed Agents

A platform team discussed a pilot of self-hosted Claude Managed Agents. These are the points they settled.

**Getting the software.** Marek could not find a download. Lena explained that access, including the release archive, is requested from the Anthropic account team. She added that their Claude Console organization might already have it, in which case Marek only needed to sign in to the Claude Console and switch to that organization.

**Picking hardware.** Marek offered a single-CPU virtual machine. The Docker Compose stack asks for an x86-64 or Arm host with two or more CPUs, but a smaller host is handled by one setting in the `.env` file, set to the host's CPU count:

```bash
CMA_SANDBOX_CPUS=1
```

**What lives on the host.** Lena asked what else was on that VM. Agent tools run in containers on the Docker host, so the host should carry nothing worth protecting. Marek cleared off an old project before starting.

**Exposure.** Marek assumed nobody else could reach the server, because port 8400 is published only on `127.0.0.1` by default. Lena pointed out the exception: with some Docker Engine releases before 28.3.3, machines on the local network can reach it as well, and the traffic is plain HTTP. They installed the latest Docker Engine.

**After the pilot.** Someone suggested keeping the same stack for real traffic. The team declined, since Compose is the development setup and is not for production. Their production plan uses the two Helm charts in the release on Kubernetes, as Anthropic recommends.